**What comes back when you fetch a tunnel certificate**

Kwame is writing a test fixture for a parser that his predecessor left untested. The parser reads the reply his company's tooling gets when it looks up one certificate on an MCP tunnel, and he needs a realistic payload.

That reply comes from the beta Get Tunnel Certificate endpoint of the Claude Admin API, which returns a `BetaOrganizationTunnelCertificate` object. An example 200 response has seven fields:

```json
{
  "id": "tcrt_01JmWq4ZxnBvR7tKpY2sLdH9",
  "archived_at": "2024-11-01T23:59:27.427722Z",
  "created_at": "2024-10-30T23:58:27.427722Z",
  "expires_at": "2024-10-30T23:58:27.427722Z",
  "fingerprint": "9f86d081884c7d659a2feaa0c55ad015a3bf4f1b2b0b822cd15d6c15b0f00a08",
  "tunnel_id": "tnl_01Hx9Kp2RtQvMn3sWbYdLcF8",
  "type": "tunnel_certificate"
}
```

Kwame can use this as his fixture, covering `id`, `archived_at`, `created_at`, `expires_at`, `fingerprint`, `tunnel_id` and `type`. He should note beside it that the endpoint, `GET /v1/organizations/tunnels/{tunnel_id}/certificates/{certificate_id}`, is deprecated and will be removed after a migration window, with `/v1/tunnels` on the Claude API as its successor.